Before adapting a long comic script, a publishing tool displays how many input tokens the job will use. The number covers the working model but omits the Opus model that it consults.

This is how token counting treats a request with the advisor tool (beta, header `advisor-tool-2026-03-01`): it returns only the input tokens of the executor's first iteration, the executor being the model that does the main work. A rough figure for the advisor takes a second count of the same messages, with `model` set to the advisor model. In Python:

```python
client.beta.messages.count_tokens(
    model="claude-opus-5-6",
    messages=messages,
)
```

The TypeScript method is `client.beta.messages.countTokens()`, the CLI command is `ant beta:messages count-tokens`, and the HTTP endpoint is `POST /v1/messages/count_tokens`. The result is an estimate; actual advisor usage is reported in the response's `usage.iterations`.